**`tool_choice.disable_parallel_tool_use` versus `parallel_tool_calls`, as compared in MCP SEP-1577**

`tool_choice.disable_parallel_tool_use: true` is the Anthropic API idiom for avoiding parallel tool calls, and the top-level param `parallel_tool_calls: false` is the OpenAI API idiom, according to SEP-1577, the Model Context Protocol (MCP) proposal on sampling with tools created 2025-09-30. The proposal preferred the Anthropic form: when unset, its default is false, which leaves parallel tool calls allowed. That preference did not end up in the schema, since the flag was later removed from the sampling `ToolChoice` interface. SEP-1577 is Final and preserved as history, not as the current specification.